If every person able to obtain a token for your configured audience should have access to a self-hosted Claude Managed Agents server, you can name a fallback role for callers whose groups match nothing. That fallback is `default_role` in the OpenID Connect issuer's `auth.issuers` entry. Leave it out when only some token holders belong on the server, and grant access through the `group` and `role` pairs in `roles` instead. At least one of the two fields should be present, and using them together is allowed.